To keep rows tidy, a construction firm's data loader skips the `sessions` object whenever a user has zero sessions that day. Use of the firm's estimating skill now looks close to nil.

The loader reads `chat_cowork_unified_metrics` from List User Activity in the Claude Enterprise Analytics API. Under the session rule of November 20, 2026 for Chat and Cowork unified, skill and plugin use counted in `sessions` even on a day with no session. The skip has to go.

A gap can remain afterward. For chats that the gradual change had reached, the API did not get the names of some skills that Anthropic did not make, such as an organization's own. `distinct_skills_used_count` could leave those skills out, and its sum across `chat` and `sessions` could be lower.